**Q: We run Claude Desktop through our MDM and point it at our own cloud provider. If we switch to managing it in the admin console, do we have to change providers?**

No, with one exception. A Claude Desktop fleet configured through MDM, a bootstrap server, or the in-app configuration window can move to the Enterprise Admin Console and keep its current inference provider, meaning the service that runs the model. The exception is the Claude API: if that's your provider, you can't carry it over.

Two things come before the migration itself. Request an organization, and connect your identity provider to it. After that, run through the migration steps on a test device before you touch the rest of the fleet.